**Q: Which option do I pass to `$.model.complete` to keep my cached prompt alive for an hour? My Claude Code mod only runs every twenty minutes or so.**

The call itself doesn't control that. The TTL, meaning how long a prompt cache entry lives, comes from the user's Claude Code settings and not from the mod's `$.model.complete` call.

A cache entry lasts five minutes after its last use, so calls twenty minutes apart are further apart than the TTL and won't read what the previous call wrote. To get one hour, set `subagentPromptCacheTtl` to `1h` in the Claude Code settings. Because it's a user setting, the TTL for a mod that other people run depends on each person's own settings.